**Q: I ran the Claude Office add-in export with the example path, but that's still on the laptop we're about to wipe. I need to move it somewhere else first, don't I?**

You do. The example paths in the `claude-for-msft-365-install` plugin, `~/claude-export` on macOS and `$env:USERPROFILE\claude-export` on Windows, are inside the user's profile on that device. A rebuild, reimage or profile cleanup wipes an export left there along with the original data, which Anthropic cannot restore.

Move the folder off the device beforehand. Since it contains sign-in credentials, connector tokens and conversation text, choose storage that only the people who need it can read.